**Q: I told Claude in Chrome to show me the emails before deleting them. What will I get back, and can I rescue a newsletter I still like?**

Having asked to review first, you get a breakdown of the flagged Gmail messages with counts by category and by sender. One sample run reported 847 matching emails, including 312 from retailers and brands and 203 unopened newsletters, with individual senders such as Morning Brew (67 emails) listed underneath. Claude in Chrome also reports what it left alone, such as emails from people or messages with attachments, and asks whether to delete everything or keep some senders.

To rescue a sender or category, name it in your reply:

```
Keep Morning Brew and the Figma updates. Delete everything else.
```